The webinar "Claude Corps Cohort 2: How to Become a Host Organization", presented by Anthropic, CodePath and Social Finance, sets out the Cohort 2 timeline under the heading "The Claude Corps journey". According to the webinar, that timeline begins with intake in October. It runs through to Basecamp and to the fellow's start at the host organization, which falls in late February 2027.